The `resource_metadata` URL in a `WWW-Authenticate` header takes priority when a Model Context Protocol (MCP) client looks for a server's Protected Resource Metadata, the RFC 9728 document listing authorization servers. The 2026-07-28 MCP specification says clients MUST support both the header mechanism and the well-known URI mechanism, and use the header's URL when it is present. Without it, clients MUST fall back to well-known URIs, endpoint-path form first and root form second. For an endpoint at `https://example.com/public/mcp`, the order is:

```
https://example.com/.well-known/oauth-protected-resource/public/mcp
https://example.com/.well-known/oauth-protected-resource
```